**Q: Setting the Claude Tag guest policy to `channel_only` returns 400. Is my JSON wrong?**

Compare it with the expected object, `{"type": "channel_only"}`. If it matches, the likely cause is availability: the Claude Tag API (beta, limited to Claude Enterprise organizations) returns `400` for a request that sets `channel_only` when the option isn't available to your organization. In that case, the remaining values are `{"type": "allow"}`, where Claude answers, and `{"type": "restrict"}`, where it doesn't.

Where it is available, this policy appears in claude.ai as **Channel only**. Claude goes on answering while a Slack guest is in the channel, but it uses only the Bundles attached to the channel itself. That limit holds for everyone in the channel while the guest is present.